**With the single-value enums removed from Anthropic's SDKs, what kind of thing is a required `type` field now? Is this a new convention to learn?**

You have already met it if you have used `TextBlockParam` for ordinary messages. For Claude API version 2026-10-21, required `type` fields that can hold just one value, nearly all on beta Managed Agents classes, adopt the style that class had in each SDK:

- In Java SDK v3, the field is a `JsonValue` that the builder fills in, as on `TextBlockParam`.
- In the PHP SDK, it is a string whose default is the one value, as on `Anthropic\Messages\TextBlockParam`.
- In Ruby SDK v2, it is declared as a constant, as on `Anthropic::TextBlockParam`.

Optional `type` fields are outside this change and keep their enums.